A graphics programmer writes her own renderer for weather maps and plans to feed full HD pictures into a meeting. She has to allocate the buffer by hand and needs the exact byte layout.

Frames for the virtual camera of the Zoom Windows Meeting SDK use YUV420, also called I420, as the send-raw-data example in the Zoom plugin for Claude (anthropics/knowledge-work-plugins) lays out. The buffer begins with the Y plane, which holds luminance at full size. The U plane (Cb) follows, then the V plane (Cr), each at half the width and half the height. The total is width × height × 1.5 bytes.

For 1920x1080, the Y plane takes 2,073,600 bytes. U and V are each 960x540, or 518,400 bytes. Her buffer must therefore hold 3,110,400 bytes per frame.